**Q: I've got an API key for my Microsoft Foundry resource. How do I set up a Claude client with it in TypeScript?**

Use the Anthropic SDK for Microsoft Foundry, `@anthropic-ai/foundry-sdk`. Import the `AnthropicFoundry` class and construct it with your key and your Foundry resource name:

```ts
import { AnthropicFoundry } from '@anthropic-ai/foundry-sdk';

const client = new AnthropicFoundry({
  apiKey: process.env.ANTHROPIC_FOUNDRY_API_KEY,
  resource: 'example-resource',
});
```

The `apiKey` line reads the key from the `ANTHROPIC_FOUNDRY_API_KEY` environment variable, which is also that option's default. Replace `'example-resource'` with the name of your own Foundry resource. The resulting `client` accesses the Claude API via Microsoft Azure AI Foundry, and you send requests with `client.messages.create`.